An `input_tokens_per_minute` limit on a Claude API workspace counts cache reads along with all other input tokens. For that reason it can reject requests that read mostly from the cache, even while the organization's limit still has room. The limit is set with the beta Set Workspace Rate Limits endpoint, where the alternative type `input_tokens_per_minute_cache_aware` does not count cache reads.